**`mip_label_guid` versus `mip_label_name`**

`mip_label_guid` identifies a sensitivity label by its ID and is the one to use in `access_policies` statements, the document-scoped rules of the Claude for M365 add-ins. Avoid `mip_label_name`. Office for the web, Office for Mac, and SharePoint can save only the label's ID in a file, so a `deny` statement that compares a label's name to a value does not block such a file. A label ID matches that one label and not its sublabels, so list the ID of each sublabel you want to cover.